A data engineer named Tomasz is writing a nightly job that pulls figures on the artifacts created across his organization's Claude use. He wonders whether he must loop through pages of results or worry that only the top entries come back.

For artifact activity in the Claude platform's organization Analytics API, he does not. Artifacts form a small finite cube: one axis is the canonical MIME type, which has 8 values including `other`, and the second axis is shared versus private. Because the combinations are so few, the response of `AnalyticsArtifactActivity` objects is the full set of non-empty buckets for the day. It is not a ranked list and it is not paginated. A bucket with no activity is not part of that set, so Tomasz should expect rows only for the type and sharing combinations that are non-empty.